Hana is a student who writes Swift on a Mac at university and on a Linux laptop at home. She would like code assistance in Claude Code on both machines and is unsure what to set up or how to switch it on. The Swift LSP plugin for Claude Code, which integrates Apple's SourceKit-LSP language server, asks for two steps. First, Swift has to be installed on the system: via Xcode on macOS, or from swift.org on Linux. Second, she opens any Swift project. The language server then activates automatically when she works with .swift files, and it provides code assistance as she develops. For Hana, that means installing Xcode on the Mac and getting Swift from swift.org on the laptop.